A Python developer working on a newsletter sign-up form already describes his data with Pydantic classes. He wants Claude's reply about a rejected sign-up to arrive in the shape of one of those classes, and he is unsure which SDK call accepts it.

Structured outputs, the Claude API feature that makes a response follow a JSON schema, are requested in the Anthropic Python SDK through `client.messages.parse()`. The `output_format` argument takes a Pydantic `BaseModel` class, and that class defines the schema. The client comes from `Anthropic()`. This shortened example uses `claude-opus-5-6`:

```python
from pydantic import BaseModel

client = Anthropic()


class APIResponse(BaseModel):
    status: str


response = client.messages.parse(
    model="claude-opus-5-6",
    max_tokens=1024,
    output_format=APIResponse,
    messages=[
        {
            "role": "user",
            "content": "Write an API response: request req_2abc3def has an invalid email.",
        }
    ],
)
```

He passes the class itself, `APIResponse`, with no parentheses after it.